# Configuration review: scheduled task keys for Claude Desktop on 3P

An administrator of Claude Desktop on third-party (3P) proposed the rollout below. The goal is for scheduled tasks, which are saved prompts that run at set times, to finish on users' devices without anyone present.

| Key | Proposal |
|---|---|
| `scheduledTasksEnabled` | leave scheduled tasks on |
| `autoModeEnabled` | leave unset |
| `skipApprovalsEnabled` | `true` |
| `keepAwakeEnabled` | block keep-awake |
| `mcpScheduledTaskApprovalLifetimeDays` | set a limit |

**`scheduledTasksEnabled`: agreed.** This one key switches scheduled tasks on or off for both the Claude and Code tabs. A value of `false` would also disable reminders: Claude couldn't set any, and pending ones wouldn't be sent.

**`autoModeEnabled`: reconsider.** Unset behaves like `false`, so new Claude tab tasks start in **Manual**. In version 19.56994.0 or later, `true` starts them in **Auto**, whether the user or Claude creates them. A task that Claude creates in a project chat's thread still starts in **Manual**.

**`skipApprovalsEnabled`: confirm the intent.** In 20.3155.0 or later, `true` lets users pick **Skip all approvals** under **Permissions** for a Claude tab task. Those runs act without most approvals, including at an unattended device.

**`keepAwakeEnabled`: conflicts with the goal.** The key either allows keep-awake or blocks it and hides its toggles. A local run needs an awake device with the app open, so blocking keep-awake removes the user's setting for preventing idle sleep.

**`mcpScheduledTaskApprovalLifetimeDays`: agreed, with a caveat.** It sets the number of days that a task's approvals of connector tools and of file deletion last. Some approvals fall outside it, so the limit doesn't apply to everything a user has allowed.